**AI School by MakeBox plugin: what does it connect to?**

It connects to `school.makebox.ai`. The "What's included" list on the plugin's Claude marketplace page starts with a connection named Makebox AI School, and its description reads "Connects to school.makebox.ai". The spelling differs slightly between the two names: the plugin is called AI School by MakeBox, with a capital B, while the connection is written Makebox AI School. The same list also holds the plugin's named components, such as `lesson-navigator` and `mentor-requests`, but Makebox AI School is the entry that names a host.